**Q: Need one Claude Code run with hooks off. Don't want to touch the repo's settings files. Possible?**

Yes. Pass the `disableAllHooks` setting on the command line with the `--settings` flag:

```bash
claude --settings '{"disableAllHooks": true}'
```

This value takes precedence over project and local settings, so it turns hooks off for that run whatever the project's settings say, even if `.claude/settings.json` has `"disableAllHooks": false`. The hook definitions stay in their files.

The flag has one limit. Hooks that an administrator configured through managed policy settings can be disabled only by `disableAllHooks` set at the managed settings level, so any such hooks still run during your session.